A platform engineer gets this notice in Claude Code and wants to know what reasoning sits behind it:

```text
bash blocked by auto mode · /permissions · Auto mode: [Data Exfiltration]
```

Auto mode routes tool calls through a classifier instead of routine prompts, and the text in square brackets names what the classifier matched. If it is a rule built into Claude Code, she passes the name without brackets to read the full wording:

```bash
claude auto-mode defaults --label 'Data Exfiltration'
```

Matching is a case-insensitive prefix on each rule's label, and sections with no match print as empty lists. Broad policy names from the server-side classifier, such as `[Unauthorized Access]`, are only categories whose wording this command doesn't list. While `/status` shows `Auto mode server` as `Enabled`, the server's built-in rules can differ from the output.